**Q: Claude refused a long conversation, so I want to retry it on a different model. Do I have to pay to cache the whole thing again?**

Not if you use fallback credit, a beta feature of Claude Platform enabled with the header `fallback-credit-2026-07-01`. A refusal from a supported model, such as `claude-opus-5-5`, can carry a credit token. When your retry on the other model sends that token in `fallback_credit_token`, the retry is billed at cache read prices, so you avoid paying twice to cache the same conversation. The credit depends on sending the token. A retry that leaves it out is charged at the normal price. Cache read prices differ by model, so there is no single rate for every retry.